**Troubleshooting analytics chat in Claude**

Analytics chat is the Enterprise plan feature in which you ask Claude plain-language questions about your organization's usage and receive a chart and a summary.

**The "Analytics Chat" tab is missing**

First confirm that you are in the right place. After signing in to your Claude account, click your name in the lower-left corner and select "Analytics"; the "Analytics Chat" tab is there. If it does not appear, check two conditions:

1. Your organization is on the Enterprise plan.
2. Your account has access to the analytics dashboard. Analytics chat uses the same permissions as the rest of that dashboard, so an account that can see the All activity view under Analytics qualifies.

Admins who still do not see the tab should contact their Anthropic account team.

**A query times out or shows raw data instead of a chart**

Large organizations can wait up to two minutes for a query to finish. When the same query fails repeatedly, try a shorter date range, or contact support and include a screenshot of the result.

**The data looks out of date**

Look at the date shown on the result, which marks the most recent data available. Analytics chat is not a real-time view. Its data is refreshed daily, and a lag of one to two days is typical. Contact Support if the data is more than two days behind.